A client that renders assistant text while a Claude Managed Agents model request is still running needs to know whether the partial text will agree with the final message. It will agree from the first character up to wherever the partial text ends. Live previews guarantee this: the `event_delta` text for one `(event_id, index)` key, concatenated in arrival order, forms a prefix of `content[index].text` in the buffered event, which is the completed event sent after the request finishes. Load can cause the server to drop later deltas, so the prefix may be shorter than the full text.